**Mouse members of `browser_toolset_20260801`**

`browser_toolset_20260801` is the browser toolset of the Claude API beta Messages endpoint (POST `/v1/messages`), a single `tools[]` entry that declares the browser tool family. Its optional `configs` object takes overrides keyed by member name, and the mouse-action members it accepts include `left_click`, `left_click_drag`, `left_mouse_down`, `left_mouse_up`, `middle_click`, `right_click`, `double_click`, `triple_click`, `mouse_move` and `hover`. Each of these keys is optional and nullable. Any mouse member not mentioned in `configs` keeps its default settings.